Handling a support escalation with no human intervention could involve five actions by an AI agent: reading the customer's issue, checking the account's history, consulting knowledge bases, drafting a personalized response and bringing in specialists. This sequence is offered as an illustration of what an agent could do, and it appears in the Anthropic guide titled "Building Effective AI Agents."